**Q: What's the call sequence for reordering gallery videos with the Zoom Meeting SDK on Windows?**

The Windows-only `ISetVideoOrderHelper` follows a three-step transaction pattern in the Zoom plugin's Meeting SDK guide. First, call `SetVideoOrderTransactionBegin()`, which clears any previously prepared order. Second, call `AddVideoToOrder(userId, position)` for each user you want to place. Third, call `SetVideoOrderTransactionCommit()`. Both the begin and commit calls return an `SDKError`, which you compare with `SDKERR_SUCCESS`. The example below, where `orderHelper` points to the helper, stops if the begin call fails.

```cpp
#if defined(WIN32)
SDKError err = orderHelper->SetVideoOrderTransactionBegin();
if (err != SDKERR_SUCCESS) return;

orderHelper->AddVideoToOrder(hostUserId, 0);
orderHelper->AddVideoToOrder(presenter1Id, 1);

err = orderHelper->SetVideoOrderTransactionCommit();
if (err != SDKERR_SUCCESS) {
    // Commit failed
}
#endif
```